**Restricting plugin marketplaces for Claude Code alongside Claude Desktop on 3P**

To limit the plugin marketplaces available to Claude Code running in a terminal, an administrator sets marketplace restrictions in Claude Code's managed settings. The same step matters on any device that receives those managed settings, since they can take precedence over the app's own restrictions during Code sessions in Claude Desktop on third-party (3P). The app-level key for blocking user-added marketplaces, `userPluginMarketplacesEnabled`, has no effect on Claude Code in a terminal.